A data analyst building her first Claude Code plugin worries that she'll be left alone to work out how to test it, while her experienced colleague would prefer no hand-holding. The `/plugin-dev:create-plugin` workflow in Anthropic's plugin-dev plugin leaves that choice to the user.

In Phase 7, after giving installation instructions, a verification checklist and testing recommendations, the workflow tells Claude to ask: "I've prepared the plugin for testing. Would you like me to guide you through testing each component, or do you want to test it yourself?"

If the analyst asks for guidance, the workflow has Claude walk through testing each component with specific test cases. The walkthrough depends on her wanting it, so the colleague can decline and test the plugin himself, using the checklist and recommendations already provided.